**Q: I'm porting a Claude Agent SDK script from Python to TypeScript. In Python I used `isinstance()` on everything. What's the equivalent?**

The TypeScript Claude Agent SDK (`@anthropic-ai/claude-agent-sdk`) uses string fields. Compare `message.type` against values like `"assistant"` or `"result"`, then compare `block.type` for content blocks: `"text"` blocks have `block.text`, and `"tool_use"` blocks have `block.name`.

```typescript
import { query } from "@anthropic-ai/claude-agent-sdk";

for await (const message of query({ prompt: "Summarize this project" })) {
  if (message.type === "assistant") {
    for (const block of message.message.content) {
      if (block.type === "text") {
        console.log(`Claude: ${block.text}`);
      } else if (block.type === "tool_use") {
        console.log(`Tool call: ${block.name}`);
      }
    }
  }
  if (message.type === "result") {
    console.log(message.subtype);
  }
}
```

Note that blocks live at `message.message.content`. Wrap the loop in `try`/`catch`, since a single-shot `query()` throws after yielding an error result.